**Q: To keep things simple, I was going to issue one long-lived cloud key that our whole Cyber Verification Program team shares in Claude Desktop on our cloud provider. Any problem with that?**

Two problems. The Cyber Verification Program's security requirements don't permit long-lived cloud credentials, and each approved user must sign in as themselves, which rules out a shared identity. For Defense Access, the Cyber Verification Program article in the Claude Help Center sets out separately when the rule on long-lived credentials applies.

Read those security requirements before you decide how users authenticate to your cloud provider. If you're moving from Claude Enterprise, make that check part of the plan so the sign-in method you choose meets them.